The finance manager of a small startup asks what each run of the company's invoice agent costs. The developer was about to estimate it by counting characters in prompts. The Claude Agent SDK already reports the numbers: every `ResultMessage`, the last event of a run, carries per-run metrics in `.total_cost_usd` and `.usage`. They cover input and output tokens, cache reads, cache writes and turn count. In Python:

```python
from claude_agent_sdk import ClaudeSDKClient

async def report(options, msg):
    async with ClaudeSDKClient(options=options) as client:
        await client.query(msg)
        messages = [m async for m in client.receive_response()]
    final = messages[-1]
    usage = final.usage or {}
    print(final.total_cost_usd)
    print(usage.get("input_tokens", 0),
          usage.get("cache_read_input_tokens", 0),
          usage.get("cache_creation_input_tokens", 0))
```

`options` is the agent's `ClaudeAgentOptions`. These figures come with every run, whether or not telemetry export is switched on.